**Scope and Abstractions: two limits on Claude's coding work**

The Scope and Abstractions rules in Anthropic's anti-overengineering sample prompt keep Claude Opus 4.5 and Claude Opus 4.6, which tend to overengineer, within the request. Scope says:

```text
- Scope: Don't add features, refactor code, or make "improvements" beyond what was
asked. A bug fix doesn't need surrounding code cleaned up. A simple feature doesn't need
extra configurability.
```

Abstractions complements it by excluding helpers, utilities, or abstractions for operations done only once, along with any design aimed at hypothetical future requirements.